An executive assistant manages her director's inbox, which she opens from her own Outlook with permission that the director granted. She also helps answer the team's common address, where five people read the same mail. She hopes that Claude can sort both each morning.

Claude for Outlook, the add-in that brings Claude into Outlook, cannot do either job. The director's inbox is a mailbox opened as a delegate, meaning on another person's behalf, and the team address is a shared mailbox. Neither type is supported. The add-in searches, triages, and moves mail only in the user's own mailbox. The assistant can still use it for mail addressed to her, for example to triage her unread messages or draft replies, while she continues to handle the director's inbox and the shared address without the add-in.